**Questions and Answers: Prompt Injection and Claude Code's Sandbox**

*Why does prompt injection matter for Claude Code?*
Claude Code moves through a codebase, edits multiple files and runs commands to verify its work. Anthropic said in October 2025 that granting this much access can introduce risks, especially in the case of prompt injection. Its example is Claude deleting files that the user didn't intend to delete.

*Which boundaries are meant to contain such an attack?*
There are two, both built on operating system-level features. The first, filesystem isolation, ensures that Claude can access or modify only specific directories, and it is particularly important for stopping a prompt-injected Claude from modifying sensitive system files. The second, network isolation, ensures that Claude connects only to approved servers, which prevents a prompt-injected Claude from leaking sensitive information or downloading malware.

*Would one boundary be enough?*
Anthropic says no. An agent that is compromised but has no network isolation could exfiltrate sensitive files such as SSH keys. An agent that is compromised but has no filesystem isolation could easily escape the sandbox and gain network access. Effective sandboxing, in Anthropic's view, requires the two together.

*What does Anthropic claim when an injection succeeds anyway?*
The company's claim is that sandboxing ensures even a successful prompt injection is fully isolated and cannot impact overall user security. In concrete terms, Anthropic says a compromised Claude Code can't steal your SSH keys or phone home to an attacker's server.